**Worked example: what context editing does to one agent's history**

Consider an agent on Claude Opus 5.6 (`claude-opus-5-6`) that uses tool result clearing, the `clear_tool_uses_20250919` strategy of the context editing beta. The beta is offered on the Claude API, Amazon Bedrock (also bedrock-runtime), Claude Platform on AWS, Claude Models on Google Cloud (Anthropic managed or Google managed) and Microsoft Foundry.

The history holds four tool calls, oldest first:

1. A file read.
2. An async tool call that the application answered with `status: "running"` and that has since ended.
3. A web search.
4. Another file read.

Once context exceeds the configured threshold, clearing begins with the oldest result, from call 1, and a placeholder marks the removal. Call 2 is exempt. The strategy never clears a call answered as running, nor its results after it finishes, so those tokens remain in the prompt. It is also left out of the count for `keep` and for a `trigger` measured in `tool_uses`, which means three of the four calls are counted.

Thinking is a separate matter. A single assistant turn in this history may contain several content blocks because of tool use, and several `thinking` blocks if interleaved thinking is in play. The request omits `clear_thinking_20251015`, so the default for Claude Opus 4.5 and later applies and all prior thinking is kept.

These edits happen in real time. Context editing is eligible for zero data retention (ZDR), with restrictions for Covered Models.